**I'm new to plugins. The InHeat Control one lists something just called "control". What is that for?**

In the InHeat Control plugin for Claude, "control" is a skill, meaning a set of instructions that Claude follows. It covers two things. One is how to answer questions about InHeat projects, buildings, apartments, controllers, heating zones and meters using the InHeat Control connector. The other is how to connect that connector, which links to ai.inheat.hu. Despite its name, the skill belongs to a read-only plugin, which is for asking about the buildings, apartments and controllers you manage in InHeat Admin. InHeat customers in the European Union are the plugin's intended users.